Creating both tunnel tokens, the connect token and the setup token, is enough for an attacker to impersonate your MCP tunnel proxy in Claude Enterprise. The role with that ability is the Owner (Owner or Primary Owner), so a stolen Owner session on claude.ai works without any other secret. Choose the incident procedure by what might have gotten out. One kind of token calls for responding to a leak. Both tokens, a private key, or an Owner's account calls for responding to a compromise.